For someone using Claude Code inside VS Code, version 2.1.120 replaced the plain-text session cost with a native dialog called Account & Usage, which opens on typing `/usage`. In the same release, voice dictation in VS Code started to follow a preference from the user's settings file: the `language` setting in `~/.claude/settings.json`.